PMO, IT, marketing, finance and operations are the five functions whose teams are said to use one AI workspace across the enterprise. The claim comes from the Claude Marketplace listing for monday, which names these groups when it introduces the product. The list of users is the listing's statement about monday's customers.